**"You said it was fixed, but the button is still there"**

An IT coordinator switched off sign-in for a connector an hour ago by setting `"discover": false` in its `mcp_servers` entry. That key lists the remote MCP servers that the Claude Office add-ins use on third-party platforms such as Microsoft Foundry, and `discover` controls OAuth sign-in. A copywriter who has had Word open since morning reports that "Connect" still appears in the "Connectors" menu.

The coordinator doesn't need to redo the edit yet. After `discover` changes, an add-in that is already running can keep showing the old "Connect" button until it reloads.

Her message to staff can be short. People on the desktop apps restart Excel, PowerPoint, Word or Outlook. People working in Office on the web reload the page.